**Q: Embeddings tool search loop: how does it know when to stop?**

It reads `response.stop_reason` after each call. The Python loop in the Claude Cookbook recipe "Tool search with embeddings" (November 24, 2025) handles three cases. On `end_turn` it prints Claude's final text and exits. On `tool_use` it runs the requested tools, adds their results to the messages and continues. Any other value prints "Unexpected stop reason" and breaks out. This outline omits the printing and tool handling:

```python
for turn in range(max_turns):
    ...
    if response.stop_reason == "end_turn":
        break
    if response.stop_reason == "tool_use":
        ...  # run tools, append results
    else:
        print(f"\nUnexpected stop reason: {response.stop_reason}")
        break
```

The loop is also bounded by `max_turns`, which defaults to 5 in `run_tool_search_conversation`.